**Troubleshooting: Remove RBAC Group Member did not succeed**

*Symptom.* A request to the Claude API's Remove RBAC Group Member endpoint, `DELETE /v1/organizations/rbac_groups/{rbac_group_id}/members/{user_id}`, comes back with an error in place of a confirmation that the User left the RBAC (role-based access control) Group.

*Look inside the response body first.* The endpoint has its own error codes, and each one is delivered as the value of `error.details.error_code`. The HTTP status alone does not always identify which code was returned, so read that nested field.

*If the status is 400.* Two endpoint-specific codes share this status. The field `error.details.error_code` may hold `rbac_group_grants_owner_access` or `rbac_group_owner_access_unconfirmed`. Since both arrive as HTTP 400, the code string is what tells them apart.

*If the status is 403.* The endpoint-specific code paired with this status is `sandbox_egress_restricted`, found in the same field.

*If none of those three codes appears.* Like any method in the Claude API, this one can also return the API's general HTTP errors. The three named codes are not the complete set of possible failures.

*Check whether the operation applies at all.* Two limits hold no matter how well the request is formed. Only Claude Enterprise organizations have the RBAC Groups API. In addition, a group that an identity provider provisioned, meaning its source type is `"scim"`, has membership that the API cannot modify. Confirm the organization type and the group's source type before sending the same request again.